**Q: I assumed the Claude "get a model" endpoint only accepts exact model IDs and rejects aliases. Is that right?**

No, it accepts both. The Get a Model endpoint of the Claude Models API, `GET /v1/models/{model_id}`, has one path parameter, `model_id`. It is a string, and its value can be a model identifier or a model alias. Either one goes in the same position at the end of the URL, for example `https://api.anthropic.com/v1/models/claude-opus-5-5` for the identifier `claude-opus-5-5`. Passing an alias is in fact one of the endpoint's intended uses, because the response lets you resolve that alias to a model ID.